**Bringing an existing Bundle attachment into Terraform**

A Bundle may already be attached to a Slack channel or workspace before Terraform manages that attachment. To bring such a Bundle Target under the Anthropic Terraform provider, run `terraform import` and pass a composite ID: the bundle ID, a slash, then the target ID, written `<bundle_id>/<target_id>`.

```shell
terraform import anthropic_beta_claude_tag_bundle_target.example_beta_claude_tag_bundle_target '<bundle_id>/<target_id>'
```

Here `example_beta_claude_tag_bundle_target` is the example's local resource name, and the resource type being imported is `anthropic_beta_claude_tag_bundle_target`.